**I'm new to this. I tested 20 typical requests on the Claude API at low and high effort and they scored the same, so can I go low everywhere?**

Check first whether those 20 requests included anything difficult. An effort curve, which shows pass rate and cost at each `output_config.effort` level, is flattest on easy tasks, so a sample of routine requests tends to make the levels look alike. Higher effort earns its cost on the hard tail of a workload.

Add a hard case that you already know about and run the sweep again. If the lower setting handles that one too, you have much better evidence for lowering effort than an easy sample can provide.